Marcus runs an auto repair shop and is in a hurry. He tells Claude to "just run payroll" and has no interest in a forecast tonight.

The plan-payroll skill in Anthropic's Small Business plugin tells Claude to do the cash check anyway. That check is Step 1, which invokes the `cash-flow-snapshot` skill to forecast whether payroll is covered. The skill's reasoning is that the check takes thirty seconds and is the reason the chain exists.

Once those numbers are produced, they are the only ones used. Step 3 invokes `payroll-prep` to assemble the run, and plan-payroll forbids recomputing the forecast there. Its rule reads, "One set of cash numbers, from one place." When `payroll-prep` reports whether Marcus's run clears, it uses the Step 1 forecast plus anything the invoice reminders in Step 2 are expected to collect.